**`agent.message` events (Claude Managed Agents, Python SDK)**

`agent.message` is the event type that carries the agent's reply in a Claude Managed Agents session. Each such event has `content` blocks, and joining the `text` of those blocks gives the full reply. After the reply is read, `client.beta.sessions.archive` archives the finished session.

```python
events = client.beta.sessions.events.list(session.id).data
agent_events = [e for e in events if e.type == "agent.message"]
reply = "".join(b.text for e in agent_events for b in e.content)
client.beta.sessions.archive(session.id)
```

The events should be read after the session has gone idle, meaning the last event's type is `session.status_idle`.